Mei runs data engineering for a publisher that keeps buckets on two clouds. She tries to register a Google Cloud Storage bucket with Anthropic and gets HTTP 400 with `provider_not_allowed`. She assumes she mistyped the provider name.

The call is Create External Storage in the Claude API (`POST /v1/organizations/external_storage`, in beta, requiring `anthropic-beta: efs-2026-10-01`). It registers a bucket in the organization's own cloud account, and its `provider_config.type` is `"aws"` for Amazon S3 or `"gcp"` for Google Cloud Storage. The code `provider_not_allowed`, returned in `error.details.error_code`, means that this request can't use External Storage on the cloud provider it named.

The code alone doesn't give the reason. The error's message says why, so Mei's next step is to read that message in the response body before she changes anything.